A supervising partner receives a brief with a note that the citations were reviewed. She wants to know how many were actually looked at and which ones still need a person.

In Anthropic's claude-for-legal GitHub repository, the brief-section-drafter skill has a cite-check end with a coverage report that answers this with numbers:

```
Checked [N] of [M] citations. [K] could not be retrieved — verify manually. [J] confirmed. [I] flagged as potential miscitations. [H] flagged as misgrounded (cite exists but doesn't support the proposition).
```

The report states how many of the total citations were checked, how many could not be retrieved and need manual verification, how many were confirmed, and how many were flagged. Flags come in two kinds: potential miscitations, and misgrounded cites, where the cited authority exists but doesn't support the proposition the brief uses it for. The partner can see from K how much manual work remains.